A hardware store's dashboard turned green as soon as its bulk Claude job finished, yet a few dozen product pages still had no how-to tips. The developer had treated "finished" and "everything worked" as the same thing.

In the Message Batches API they are different. A `processing_status` of `"ended"` says that the batch is complete, and it can still hold requests that did not succeed. The batch object fetched in TypeScript carries the totals:

```typescript
const batch = await client.messages.batches.retrieve(messageBatch.id);
console.log(`Succeeded: ${batch.request_counts.succeeded}`);
console.log(`Errored: ${batch.request_counts.errored}`);
```

`messageBatch.id` comes from the earlier `create` call. The dashboard can compare the succeeded count with the number of products submitted before it shows green. To find the affected products, the code reads `client.messages.batches.results()` and checks `result.result.type` on each item, which is `"succeeded"`, `"errored"`, `"canceled"` or `"expired"` for that one request.